**`curl` or `git` fails certificate verification in a local Code session**

On macOS, `curl` and `git` can fail certificate verification in a local Code session of Claude Desktop on 3P (third-party inference) even with `NODE_EXTRA_CA_CERTS` configured, because neither command reads it. They need their own PEM file, referenced from the `env` block of Claude Code managed settings and picked up after quitting and reopening Claude Desktop. A device's first managed settings should carry `parentSettingsBehavior`; otherwise they can replace Claude Desktop's policy, sandbox included. The two variables that must both hold the file's path are `CURL_CA_BUNDLE` and `GIT_SSL_CAINFO`.